If your GitHub token hasn't been authorized for an organization's single sign-on (SSO), linking that organization for Claude Tag takes an extra step. You first grant the authorization on github.com, then come back and link. The Git providers page in Claude's Organization settings signals this case by replacing the row's **Link** button with one labeled **Authorize SSO**, which opens github.com for you.